A web developer for a book club deploys the same meeting page to two servers. One sends the `Cross-Origin-Opener-Policy` and `Cross-Origin-Embedder-Policy` headers (COOP/COEP) and the other does not, and she wants one piece of setup code that adapts to both. The Client View example in the Zoom plugin's Meeting SDK web reference (Anthropic's knowledge-work-plugins repository) handles this in `ZoomMtg.init()`, where Client View is the full-page Zoom experience:

```javascript
ZoomMtg.init({
  leaveUrl: '/meeting-ended',
  disableCORP: !window.crossOriginIsolated, // Disable if no COOP/COEP
  success: () => {},
  error: (err) => console.error('Init error:', err)
});
```

Because the value negates `window.crossOriginIsolated`, `disableCORP` becomes true on a page without the COOP/COEP headers. The other options in the example are a `leaveUrl`, a `success` callback (where the example calls `ZoomMtg.join()`), and an `error` callback that logs an init failure.